**New to this. My schema has an array of tags, and I wanted each tag to pop onto the screen as Claude generates it. Will streaming give me that?**

You can't count on it. With Claude's JSON outputs (`output_config.format`), the stream normally advances one key and value at a time, and some values can be delivered whole instead of incrementally. A list of strings, like your tags, is one of them, and so is a list of numbers.

Strings constrained by `enum`, `const`, `format`, or `pattern` can arrive all at once too. So can any long string on Amazon Bedrock or Claude Models on Google Cloud (Google managed). Build the screen so it still looks right when the entire tag list appears in one update.